Marisol has just taken over organization administration at a publishing house. Her predecessor kept a spreadsheet of the integrations he had put off limits for requests, and she doubts that it is current.

She can read the connector request blocks directly through two beta methods of the Anthropic TypeScript SDK. For the overview, `list` takes only request parameters. To check a single block, `retrieve` takes the directory connector ID first:

```ts
const blocks = await client.beta.organization.connectorRequestBlocks.list({ ...params });
const block = await client.beta.organization.connectorRequestBlocks.retrieve(
  directoryConnectorID,
  { ...params },
);
```

The listing call is GET /v1/organizations/connector_request_blocks, and its result type is `BetaConnectorRequestBlocksPageCursor`. The single lookup is GET /v1/organizations/connector_request_blocks/{directory_connector_id}, and its result type is `BetaConnectorRequestBlock`. Marisol compares the listing with the spreadsheet row by row.